**From Analytics API key to a printed cost per tag value**

Printing what every cost code spent in December 2026, projects, chats and sessions included, begins with setting `ANTHROPIC_API_KEY` to an Analytics API key. Eligible Claude Enterprise organizations can then run this beta Usage and Cost Analytics API request, substituting their own tag key for `cost_code`:

```python
client = anthropic.Anthropic()

rows = client.beta.organization.analytics.cost.list(
    starting_at="2026-12-01T00:00:00Z",
    ending_at="2027-01-01T00:00:00Z",
    group_by=["tags.claude_apps[cost_code]"],
    limit=1000,
)

for row in rows:
    tags = row.group.tags or {}
    cost_code = tags.get("claude_apps", {}).get("cost_code")
    print(f"{cost_code}: {row.cost.amount} cents")
```

The Python SDK method doing the work is `client.beta.organization.analytics.cost.list`.